A maintainer who opens an older .NET project and finds a reference to `Anthropic` at version 3.X or below is looking at a community-built client from tryAGI, not Anthropic's official C# SDK for the Claude API. The official SDK took over that NuGet name as of version 10. If the team needs to keep the community client, the reference to use is `tryAGI.Anthropic`, the package that the tryAGI SDK moved to.